Version 10.3.0 of the Anthropic C# SDK was released on 2025-11-24 with a single feature entry covering five API additions. It added support for the Claude Opus 4.5 model, Effort, advanced tool use features, Autocompaction and Computer Use v5. The same five items appeared again in the feature list of version 12.0.0 on 2025-12-10.